A brewery's lone developer is preparing a Google Cloud encryption key for a Claude tasting-notes writer, entirely in the shell. He has two doubts: whether he must make a new container for the key when one already exists, and how to print the key's long identifier without opening a browser.

Both have short answers in the gcloud setup for customer-managed encryption keys (CMEK) with Google Cloud KMS. The container is a key ring, and creating one is only necessary when there is none to reuse:

```bash
gcloud kms keyrings create <your-keyring-name> \
  --project=<your-project-id> \
  --location=<region>
```

Since he has a ring, he skips that. The long identifier is the key's full resource name, which whoever adds the key in Claude needs. This command prints it:

```bash
gcloud kms keys describe <your-key-name> \
  --project=<your-project-id> \
  --location=<region> \
  --keyring=<your-keyring-name> \
  --format="value(name)"
```